**Self-test with answers: toolset overrides in Go and Java**

These questions concern `agent_toolset_20260401`, the set of eight prebuilt tools in Claude Managed Agents.

**1. Which toolset fields can be omitted, and what does each do?**
Both `default_config` and `configs` are optional; only `type` is required. `default_config` has the shape `{"enabled": bool, "permission_policy": {...}}` and covers all tools. `configs` is an array that overrides it for single tools, for example `{"name": "web_search", "enabled": false}`.

**2. What is the type of a `configs` entry in a typed SDK?**
It is one member of an eight-member union, with a member per built-in tool and `type` as the discriminator. `BetaManagedAgentsWebFetchToolConfigParams` is the member for `web_fetch`.

**3. How does Go select a member?**
It fills one arm of the union struct with a pointer to the per-tool type. The ellipsis stands for the entry's settings.

```go
BetaManagedAgentsAgentToolConfigParamsUnion{OfWebFetch: &anthropic.BetaManagedAgentsWebFetchToolConfigParams{...}}
```

**4. Name the remaining Go arms.**
`OfBash`, `OfRead`, `OfWrite`, `OfEdit`, `OfGlob`, `OfGrep` and `OfWebSearch`.

**5. What does Java do instead?**
It builds the per-tool type and passes it to `addConfig`:

```java
.addConfig(BetaManagedAgentsWebFetchToolConfigParams.builder()...build())
```

**6. A Go service and a Ruby service were both written when every tool shared one config type. Which must change?**
The Go service must update how it constructs entries, as must code in Java, C# and PHP. The Ruby service is unaffected if its hashes hold just `name`, `enabled` and `permission_policy`, and the same is true of such dicts in Python and TypeScript.